**`message_start` under sticky routing**

`message_start` is the stream event that names a model as a Claude API stream opens. On a turn served by sticky routing, it names the fallback model rather than the requested one. Sticky routing, part of the server-side fallback beta, sends later requests in a conversation directly to the fallback model that answered before, and on a streamed request that routing applies before the stream opens.